Passing around a privilege review can itself waive protection. A report built from entries and documents that are candidates for privilege takes on the same status as that material, so it belongs alongside privileged files, needs appropriate marking and must stay inside the privilege circle. This caution closes the output template of the privilege-log-review skill, which Anthropic publishes in the litigation-legal plugin of its claude-for-legal repository.